**I tried to tighten an agent session's cap from $20 to $5 and got a 400. Are decreases simply forbidden?**

Decreases are allowed. A Claude Managed Agents (beta) session's `max_list_cost` can move up or down, provided the new value is strictly greater than the list cost, priced at public list rates, that the session has already consumed. If the error reads `budget.max_list_cost must be greater than the session's consumed list cost`, your session had already used $5 or more, and a cap equal to the consumed amount is rejected too.

Read `usage.list_cost` on the session and choose a cap a cent or more above it, because that reported figure is rounded. Amounts are strings in cents: `"2000"` is $20 and `"500"` is $5.